**Q: Checklist for locking down the `match` block of an Okta federation rule on the Claude API?**

Make it as narrow as your use case permits. A federation rule in Workload Identity Federation (WIF) decides which Okta tokens can be exchanged for an Anthropic access token, and you have four ways to tighten it:

1. Set `subject_prefix` to the service app's full Client ID, with no trailing `*`.
2. Match `audience` to the value configured on the Okta authorization server.
3. Match custom Okta claims through the `claims` map or a Common Expression Language (CEL) `condition`.
4. Give each service app a rule of its own.

The first two look like this:

```json
"match": {
  "subject_prefix": "0oa1b2c3d4e5f6g7h8i9",
  "audience": "https://api.anthropic.com"
}
```